**I figured Claude Tag was only for quick answers while I sit in the thread. Do I have to stay around while it works?**

You don't have to stay. Claude Tag, Anthropic's product for working with @Claude in Slack, can run tasks that take days. You hand Claude a complex task, and it works on it while you move on to other projects. Anthropic describes three ways Claude gets back in touch: it follows up, it asks for input, or it comes back when the task is done. Long-running work is therefore part of what the product is built to handle.